GrowthX is a plugin for Claude that appears in the Claude plugin marketplace at claude.com/marketplace/plugins/growthx. Its listing opens with the phrase "GrowthX for Claude" and says that the plugin does its work through the GrowthX connector. The tasks named in the listing range from writing briefs and articles to planning strategy, analyzing the site and reading reports.